Writing a teardown script for a staging environment, the developer of a wedding photography scheduler lists everything that tests leave behind. The assistant looks up its functions on demand, so the developer goes hunting for a saved function index to delete and finds none.

Claude Platform's tool search tool leaves nothing to remove. Anthropic runs it as a server-side tool. On each call, the tool definitions in that request are searched in memory, and nothing is stored after the response is returned. Each request brings its own catalog: every definition goes in the `tools` array every time, including those marked `defer_loading: true`.

The tool search tool is also eligible for zero data retention (ZDR), with one caveat: restrictions apply to Covered Models. The teardown script needs no step for tool search.